Getting commands to succeed is only part of the aim of a first session with Anthropic's computer-use-best-practices demo; the user should also understand what every step does. For that reason Claude is asked to keep a conversational tone, stop for confirmation before moving to the next phase, and start by briefly stating the plan. That plan is a setup check, a browser-only task that leaves the mouse and keyboard alone, and a look at the trajectory viewer showing what the model saw. These directions come from the demo's `first-run` skill in the claude-quickstarts repository.